Every night, a cron job at a tabletop-game publisher copies out the conversations of its rules-checking agent, because the developer assumed that a run's history would vanish once the run ended. In Claude Managed Agents, which is in beta on the Claude API and Claude Platform on AWS, that assumption is wrong. A session is a stateful resource, and its transcript persists until you delete it. Last month's ruling on a card interaction can still be read in the Claude Console's session viewer by a Developer or Admin, provided nobody deleted it.

Removing old transcripts is therefore something the team does itself. Managed Agents is also not eligible for ZDR (zero data retention), with one exception: self-hosted Managed Agents under Legacy ZDR.